Claude Fable 5.2 tops the current Claude lineup on base price, at $8 per million input tokens and $40 per million output tokens. That is also more than the legacy Claude Opus 4.6, which charges $5 and $25. The two models share one default: the effort parameter starts at `high` on the Claude API. The reliable knowledge cutoff of Claude Fable 5.2, the date through which its knowledge is most extensive and reliable, is June 2026.